At an institute retreat, an astronomer complains that her observations come from several instruments and leave holes in the sky. A materials scientist replies that he knows which properties he wants but not which structure would have them.

Both problems match uses that Anthropic lists for the Claude Team plan for scientists. The astronomy example is creating a map of the full sky in ultraviolet by combining and calibrating observations from different space telescopes, then using statistical techniques to fill in regions with missing data. The materials example reverses the usual direction of search. It works backward from target properties to candidate structures, validates them with first-principles simulations, and screens for what can be synthesized. Principal investigators in the natural sciences at accredited universities and nonprofit research institutes are eligible to apply, with limited availability.